**Zoom chat bot: which API, which grant, which endpoint?**

A bot-type Zoom Team Chat integration uses the Chatbot API, authenticates with `client_credentials`, and works with the `/v2/im/chat/messages` endpoint family. Messages sent this way appear as coming from the bot. That is how the Team Chat get-started guide in the Zoom plugin, part of Anthropic's knowledge-work-plugins GitHub repository, defines the bot type. It stands apart from the user type, which uses the Team Chat API with `authorization_code` auth and the `/v2/chat/users/...` endpoints, and whose messages appear as the user. According to the guide, picking the wrong one of the two leaves auth, scopes and endpoints mismatched.